**What values are allowed under `skills:` in an agent file?**

*I've only ever written relative paths and assumed those were the sole option.*

`ant apply` (the `ant` CLI command that manages Claude API resources from files) accepts more than paths:

```yaml
skills:
  - ../skills/pr-summary   # path; a glob such as ../skills/* also works
  - skill_...              # replace with a real skill ID
  - https://github.com/<owner>/<repo>/tree/<branch>/<dir>
  - {type: anthropic, skill_id: xlsx}
```

A relative path or glob points at skill directories in your project, each with a `SKILL.md` at its root. A `skill_...` ID points at a skill that your files don't manage. A GitHub URL in that form names a directory that `ant apply` downloads and uploads. Any other value, like the `xlsx` entry above, is sent to the API exactly as you wrote it.